**The feature launched; what did it consume?**

A week after a hiking-trail app released trip summaries written through the Claude API, the founder asks how much the company has been using and spending. The developer starts multiplying request counts from server logs by a guessed average.

The Claude Console already shows both figures for a Claude Console organization, the kind used for building with the Claude API:

- The **Usage page**, at platform.claude.com/spending/api-usage, shows what the organization uses.
- The **Cost page**, at platform.claude.com/spending/cost, shows what the organization spends.

An administrator opens those two pages and answers from them. If the founder later wants the numbers delivered by a program, the Usage and Cost Analytics API reports token usage and cost. The Analytics dashboard in claude.ai serves another purpose: showing how people use Claude in a Claude Enterprise organization.